Marek is porting a school district's maintenance scripts from the Claude API to Microsoft Foundry. One script lists skills using `https://api.anthropic.com/v1/skills` and a bearer token, and he needs to know which parts to rewrite.

Two things change for List Skills on Microsoft Foundry: the URL and the authentication header.

```bash
curl https://$ANTHROPIC_FOUNDRY_RESOURCE.services.ai.azure.com/anthropic/v1/skills \
    -H 'anthropic-version: 2026-10-21' \
    -H "api-key: $ANTHROPIC_FOUNDRY_API_KEY"
```

The hostname starts with the Foundry resource, taken from `ANTHROPIC_FOUNDRY_RESOURCE`, and continues with `.services.ai.azure.com`. The path gains an `/anthropic` prefix and becomes `/anthropic/v1/skills`. In place of the `Authorization: Bearer` line, the request sends the key from `ANTHROPIC_FOUNDRY_API_KEY` in the `api-key` header, with no `Bearer` word before it. The `anthropic-version: 2026-10-21` header stays as it was in Marek's original script.